A school district's technology coordinator has just finished some admin work in Claude. He wants to leave the admin area and return to his regular work in Claude, and first he would like to adjust a preference that applies only to his own account. Neither control is where he remembers it.

The explanation is Claude's new Organization settings menu, which Anthropic announced on Dec 10, 2026 as rolling out on Team and Enterprise plans. In it, Back to app has moved to the bottom of the menu, and personal settings are in the profile menu.

For his own preference, he opens the profile menu and goes to personal settings. To leave Organization settings, he looks at the bottom of the menu and selects Back to app.